**I'm rebuilding the embedding-based tool search demo in my own Python project. Which model and request settings does it call Claude with on every turn?**

Each turn of the loop in the Claude Cookbook recipe "Tool search with embeddings" (November 24, 2025) makes the same call through the Anthropic Python SDK:

```python
MODEL = "claude-sonnet-5-5"
claude_client = anthropic.Anthropic()

response = claude_client.messages.create(
    model=MODEL,
    max_tokens=1024,
    tools=TOOL_LIBRARY + [TOOL_SEARCH_DEFINITION],
    messages=messages,
    extra_headers={"anthropic-beta": "advanced-tool-use-2025-11-20"},
)
```

The model is `claude-sonnet-5-5`, stored in a constant so that it is easy to update, and `max_tokens` is 1024. `TOOL_LIBRARY` holds the searchable tool definitions, while `TOOL_SEARCH_DEFINITION` describes the `tool_search` meta-tool that Claude uses to find them. `messages` is the conversation history so far. The beta header enables tool definitions in tool results.